The token counts in a product manager's weekly report seem too small. Her team's agent hands much of its work to subagents, helper agents that run subtasks, and the developer built the report from the `usage` field of each result.

That field explains the gap. On a Claude Agent SDK result message, `usage` covers only the main agent loop. Accounting for the whole tree of work needs a different field: `modelUsage` in TypeScript, or `model_usage` in Python. It provides whole-tree token and cost accounting.

The developer should switch the report to that field. If the code is in Python, `model_usage` is typed as optional, as `usage` is, so it must be checked for `None` before it is read.